A long Claude response uses up part of the prompt cache's lifetime while it is still being generated, so a follow-up sent soon after it ends may be later than it seems. For that reason, intervals between Claude API requests are timed from one request's start to the next request's start. A single mean of those intervals is also the wrong basis for a decision; what matters is how they are spread out. That distribution decides the cache TTL (time to live): default or 1-hour.